**Is a cookie check really necessary around the Claude sign-in button? Seems like extra work for a short test.**

**Answer:** Some gate is necessary while your OAuth app's **Who can link** setting, on its **Settings** tab in the Claude Console, reads **Test users only**. Without one, everyone visiting your login page sees a button that fails for them. A cookie is just one way to do it.

Before you deploy for a test of sign-up from your connector (part of the Signing in with Claude beta), finish three things:

- Put the test account's email address on the **Test users** list.
- Display the sign-in button to test users only.
- Confirm that your login page recognizes the tester's browser.